The shared HTTP helper in a sports-statistics app refuses to run without a workspace ID and a region. Now the developer needs a job that collects the cases Anthropic sends for review, and she can't tell which values to give it, since the app uses Claude Platform on AWS in more than one region.

For the Safety Cases API, in beta on Claude Platform on AWS, both questions go away. The `anthropic-workspace-id` header isn't needed, so the helper can leave it out of these calls. Any region's base URL will do, because each one returns the Safety Cases of every region. The job picks one base URL and needs no loop over regions.

Requests authenticate with AWS credentials and carry the `anthropic-version` header, and the Compliance API has to be on.